Does your identity provider publish `/.well-known/openid-configuration` at its issuer URL? If so, Anthropic can find its signing keys with the default setting on a Workload Identity Federation issuer, `discovery`. To hand Anthropic the address of the JWKS (public key set) endpoint yourself, choose `explicit_url`. URLs that Anthropic fetches while validating JWTs for Claude API access have to be `https` on port 443 and name a public DNS host that resolves to public IPs, never a bare IP literal. URLs that Anthropic does not fetch are exempt.